While reconciling quarterly spending, Beatriz in finance notices that her company's Claude API account switched to paying in advance at some point. Nobody recalls when it happened or what arrangement came before, and she has been digging through old email.

An administrator can look it up in the Claude Compliance API activity feed. The type `platform_billing_upgraded_to_prepaid` records that the organization's API billing was upgraded to the prepaid plan:

```
GET /v1/compliance/activities?activity_types[]=platform_billing_upgraded_to_prepaid
```

The string `previous_billing_type` states the organization's billing type before the upgrade, for example "api_evaluation". The `actor` field shows who performed the upgrade, and the optional `created_at` field supplies the time when it is present. Together they give Beatriz the earlier billing type and the party behind the change.